A startup founder began building transcription of uploaded sales calls, then her questions spread: how to trust incoming notifications, whether captions can appear during a live meeting, and which Zoom product covers a new feature. The `scribe` skill in the partner-built Zoom plugin, a reference for Zoom AI Services Scribe, handles such spillover by chaining to sibling skills according to the need. Webhook verification hardening goes to `webhooks` (`../webhooks/SKILL.md`). Real-time live transcript or media goes to `rtms` (`../rtms/SKILL.md`), because `scribe` exposes no documented real-time streaming API surface. Cross-product routing, deciding which Zoom product applies, goes to `general` (`../general/SKILL.md`). Her original task of transcribing uploaded or stored media stays with `scribe` itself.